**I've assumed that spreadsheets built by Claude have live formulas and can span several tabs, not just a flat table of typed-in numbers. True?**

Yes. Anthropic's September 9, 2025 announcement says that Claude's file creation feature builds spreadsheets with working formulas and multiple sheets. You describe what you need, and Claude creates it. Anthropic gives three examples of spreadsheets a user might ask for: financial models with scenario analysis, project trackers with automated dashboards, and budget templates with variance calculations.